**Q: Which certificate checks really stay off when `GIT_SSL_NO_VERIFY` is set on a Claude Code self-hosted runner using Anthropic-managed git?**

Checks stay on for Anthropic-managed git, where Anthropic serves a session's clones, fetches and pushes. On Claude Code v2.1.283 or later:

- The runner's own clone and fetches run without the variable and check the certificate they're presented.
- Git inside the session gets `http.sslVerify=false` in place of the variable, so checks stay off for other hosts, plus `http.<url>.sslVerify=true` entries that keep checks on for Anthropic-managed git.
- A `command` hook starts with the session's environment and gets the same.
- The `checkout` and `post-session` hooks get that configuration when the session has a repository on Anthropic-managed git.

Self-hosted environments are in public beta on Team and Enterprise plans.